**Why generating documents uses up a Claude plan faster**

Someone who spends a session asking Claude for budget spreadsheets and Word reports will use more of their plan's limit than someone who only chats. Producing files is heavier on usage than regular conversation, and the usage comes out of the same limits the plan already provides. The capability responsible is code execution and file creation, which is offered on every Claude plan (Free, Pro, Max, Ultra, Team and Enterprise) on the web, Claude Desktop and Claude Mobile.